Sharper grading definitions and better guidance for Claude produced more consistent and accurate severity classifications in one humanitarian pilot. The refinement answered a problem seen at first: rerunning an identical community feedback case sometimes led Claude to change its grade. This experience was reported by the team at Prosper Global that was testing Claude on CARM, its Community Accountability Reporting Mechanism.